Getting help from Claude inside a chat tool like Slack can be done by tagging @Claude in the thread where the discussion is happening, much as one would call on a coworker. The conversation supplies the context Claude works from, and once the task is finished the results are posted to that same thread. The Anthropic product that provides this is called Claude Tag.